Late one evening, a freelance developer edits the shell alias he uses to launch Claude Code, Anthropic's terminal coding tool. The alias passes a list of tools on the command line, and he cuts one entry short by accident. He would like to hear about a slip like that at launch, before he starts working.

Claude Code 2.1.326 added a startup warning for this case. It appears when a value given to any of three flags has an entry that doesn't look like a complete rule:

- `--allowedTools`
- `--disallowedTools`
- `--tools`

On 2.1.326, the truncated entry in his alias triggers the warning when Claude Code starts, provided it no longer looks like a complete rule. He can then open the alias, find the entry in the flag's value, write out the full rule and launch again.